A learning support coordinator has a pupil for whom numbers on a page don't seem to land, however often a topic is repeated. Anthropic's case study on RileyBot, a K-12 learning assistant powered by Claude, reports a similar case. A student with dyscalculia, a math learning disability, struggled with a concept until RileyBot explained it using building blocks instead of numbers. The student said, "my teacher's been trying to explain this to me for a month, but this is the first time I've understood it." What changed was the representation of the idea. The case study presents this single example to illustrate personalized support, which it says is always on and creates a more level playing field regardless of language, learning needs, or academic support at home.